**Q: I've seen that Claude Code's telemetry mod asks for session details. What else does it reach for, like files, settings or the network?**

Apart from its session calls, the `telemetry` mod makes nine other calls on `$`, the interface Claude Code's hooks use. It reads configuration with `settings.read` and `env.get`; the latter fetches the switches and the describing variables, each by literal name. For files it uses `fs.read`, `fs.list` and `fs.exists`. Its clock calls are `clock.after` and `clock.sleep`, and its network call is `http.fetch`. It writes to the debug log with `ui.log`. Every one of these calls is made on the interface that the `engine.create` fold handed the mod, the fold being the chain of steps at that event where the mod builds its sender.